**Q: A teammate told me Claude Code's plugin marketplace gives git 30 seconds and there's no way to change that. Is that right? We'd also like to install plugins from our own npm registry.**

Your teammate is describing the old default. Claude Code 2.1.51 raised the plugin marketplace's default git timeout from 30s to 120s, and the same release made the timeout configurable by adding `CLAUDE_CODE_PLUGIN_GIT_TIMEOUT_MS`.

Your npm setup is covered by version 2.1.51 too. When installing plugins from npm sources, Claude Code gained support for custom npm registries and for specific version pinning, so you can install from your own registry and fix a plugin at a particular version.